Both the human-readable address and the stable numeric ID of a Google service account can be made mandatory before Anthropic's Workload Identity Federation (WIF) issues a Claude API access token. This depends on the Google identity token including its `email` claim, so the request to the metadata server should carry `format=full`:

```text
GET http://metadata.google.internal/computeMetadata/v1/instance/service-accounts/default/identity?audience=https://api.anthropic.com&format=full
Metadata-Flavor: Google
```

In the federation rule, the numeric ID belongs in `claims.sub`, and the address is pinned beside it in `claims.email`.